**My test asserts `cited_text == "The grass is green."` and fails, though the printed value looks identical. Is the Claude API corrupting the quote?**

Nothing is corrupted; there is a space at the end that printing hides. A `char_location` citation, the type that the Claude API returns for plain text documents, can include trailing whitespace in `cited_text`. For the document "The grass is green. The sky is blue.", the first sentence comes back as `"The grass is green. "`, with `start_char_index` 0 and `end_char_index` 20. The second sentence then runs from 20 to 36, with the end exclusive.

Either strip the value before comparing, or compare it with a slice of the original. In Python, with `doc` as the document string and `c` as the parsed citation:

```python
assert c["cited_text"] == doc[c["start_char_index"]:c["end_char_index"]]
```